**Q: One vendor's system needs questions phrased a particular way. I assume I write that into the SKILL.md that uses it in my Claude for Financial Advisors fork?**

No, it goes somewhere else. In Anthropic's Claude for Financial Advisors plugin, skills and agents state connector behaviour generically and never describe how one provider behaves. The provider-specific description belongs in the `providers/` folder, in a file at `providers/<provider>/<job>.md`. How to word a question to a given system is one of the things those files are meant to hold. Name the folder as the provider's connector is keyed in `.mcp.json`, as in `providers/cais/ask-caisey.md`, and leave the `SKILL.md` in generic terms.